`IBOCreator` is the Level 3 helper in the Zoom Windows Meeting SDK that creates breakout rooms and assigns users to them. The Zoom plugin's singleton-hierarchy guide, in Anthropic's knowledge-work-plugins repository, reaches it from the meeting service through the breakout room controller, `IMeetingBOController`. Only hosts get a valid creator, so the pointer needs a `nullptr` check before any method is called on it.

```cpp
IMeetingBOController* boCtrl = meetingService->GetMeetingBOController();
IBOCreator* creator = boCtrl->GetBOCreatorHelper();
if (creator) {
    creator->CreateBreakoutRoom(L"Room 1");
    creator->AssignUserToBO(strUserID, strBOID);
}
```